**Checking a Google Cloud connection before saving it in Claude Desktop on 3P**

For every method other than in-app Google sign-in, a connection from Claude Desktop on 3P to Claude Models on Google Cloud (Anthropic managed) can be verified before it is applied. The service is Anthropic's Claude API billed through Google Cloud and requires app version 19.9903.0 or later. Whether the device uses gcloud sign-in, a Google credentials file or a helper script that prints an access token, **Apply Changes** and **Save & Restart** come only after a passing test. The button that runs the test is **Test connection**.